GitHub Discussions is the Model Context Protocol (MCP) project's channel for structured, long-form discussion, as set out in SEP-994 (created 2025-07-17). It has four listed uses: planning the project roadmap, publishing announcements and release communications, running community polls and building consensus, and raising feature requests that come with context and rationale.